**Checking which credential Claude Code is using**

Whenever you need to know which credential Claude Code has active, the `/status` command shows it, and you can run the command at any point. The check is useful when Claude Code is unable to prove your identity to the API. Errors of that kind, such as the message that you are not logged in, are called authentication errors.